# Lab exercise: observe the default `tool_choice` on Claude Opus 5.6

This exercise uses the Claude Messages API and the Python SDK. It defines one custom tool and leaves out `tool_choice`, the parameter that governs tool calls.

```python
client = anthropic.Anthropic()

response = client.messages.create(
    model="claude-opus-5-6",
    max_tokens=1024,
    tools=[{
        "name": "get_weather",
        "description": "Get the current weather in a given location",
        "input_schema": {
            "type": "object",
            "properties": {"location": {"type": "string"}},
            "required": ["location"],
        },
    }],
    messages=[{"role": "user", "content": "What's the weather like in London? Use the get_weather tool in your response."}],
)

print(response)
```

**Step 1: name the setting in force.** Because `tools` is present and `tool_choice` is absent, the request runs as `auto`, and Claude Opus 5.6 decides between calling a tool and answering without one. If you deleted `tools`, the default would become `none`.

**Step 2: find the call.** Look through the `content` array of the `assistant` message for a block of type `tool_use`. It holds an `id` (in the style of `toolu_01A09q90qw90lq917835lq9`), the `name` `get_weather`, and an `input` object with the arguments.

**Step 3: allow for no call.** The prompt's second sentence asks for the tool, but under `auto` that is only a request. Claude Opus 5.6 might reply without calling it, so an application has to test for a `tool_use` block instead of assuming one.

**Step 4: read what precedes the call.** A `text` block often comes first, telling the user what is about to happen. It helps a person follow along, but its phrasing is not fixed. Handle it like any other assistant text, and keep program logic independent of its format.